**HTTP 400 from Get RBAC Role**

An HTTP 400 response to `GET /v1/organizations/rbac_roles/{rbac_role_id}` can carry either of two endpoint-specific codes, so the status alone does not tell them apart. This request is the Claude API's beta Get RBAC Role call, which fetches an RBAC (role-based access control) Role and is open only to Claude Enterprise organizations. Reading `error.details.error_code` in the body separates the two cases: `organization_type_not_supported` or `parent_organization_required`. General HTTP errors are possible as well.